**Q: I'm joining our law school clinic next term and inheriting a couple of cases from students who are leaving. We use Anthropic's legal-clinic plugin. How am I supposed to find whatever they wrote up for me?**

Run `/legal-clinic:ramp` when the new semester starts. That is the step the incoming cohort takes in the legal-clinic plugin (Claude for Law School Clinics, in the claude-for-legal GitHub repository). The `/ramp` command surfaces the handoff memos for the cases assigned to each new student, so you read the ones for the cases you inherit. Those memos are the per-case write-ups produced at the end of the previous semester and kept in the plugin's `handoffs/` directory.